A freelance architect sits through client meetings all week, mutters voice memos in the car between sites, and dictates notes at her desk. She wants an AI assistant to remember all of it, but she also wants the recordings to stay on her own laptop.

Minutes Conversation Memory is a plugin listed in the Claude marketplace on claude.com for this purpose. Its listing describes it as "the private, owned conversation-memory layer for AI." According to that listing, it records, transcribes and searches every meeting, voice memo and dictation entirely on the user's own machine, with nothing uploaded, and then lets any AI that the user connects recall the material. The architect can add it with the listing's Add to Claude button, capture her conversations locally, and have a connected AI look them up later.